Travelers who want to preview places visually while keeping the practical details on their phone can combine both needs in a single file. It would hold a schedule for each day, addresses, backups for full venues, a budget estimate per day, and context on each neighborhood, plus small thumbnails (160x120px is one workable size) with clickable gallery links beside them. Asking Claude for the itinerary as a mobile-oriented Word document with these elements produces that file.